**Does `indeterminate` always mean the call is waiting for me to approve it?**

Only when the outcome is `ask`. Under the `auto` permission policy in Claude Managed Agents (beta), read the `reason_code` in an event's `evaluation` object together with the outcome:

| Outcome | `reason_code` | What happened |
| --- | --- | --- |
| `ask` | `indeterminate` | The server reached no determination, and the call paused for your approval. |
| `deny` | `high_risk` | The server evaluated the call as high-risk and denied it. |
| `deny` | `indeterminate` | The server denied the call without a determination, such as when the organization is out of credits or at a spend limit. |

The same code thus appears on a paused call and on a denied one. Use `reason_code` for branching in your client and keep it in audit records. It isn't text to display to end users.